"How does my server even know it's time to connect?" asks a backend engineer at a sales-coaching startup who wants to process calls while they happen.

According to the RTMS connection reference in the Zoom Plugin, a partner-built Claude plugin in Anthropic's knowledge-work-plugins repository, the trigger is a webhook. Zoom RTMS streams live media over WebSockets, and a connection begins when the app receives `meeting.rtms_started`, `webinar.rtms_started` or `session.rtms_started`. The payload carries what the connection needs, so the engineer's handler takes three steps:

1. Extract `server_urls`, the stream ID, and either `meeting_uuid` or `session_id`.
2. Generate an HMAC-SHA256 signature using that `meeting_uuid` or `session_id`.
3. Connect to the signaling WebSocket, the control connection where the handshake happens.

The media server URL arrives later, in the signaling server's handshake response.